Raw HTTP clients have no Anthropic SDK to pass trace context along, so nesting Claude API spans under your OpenTelemetry spans means copying the active span's context into the headers yourself. Do it, for instance, when creating a Managed Agents session or before a POST to `https://api.anthropic.com/v1/sessions/{SESSION_ID}/events`, which uses the Managed Agents beta header. In Python, the call that performs the copy is `TraceContextTextMapPropagator().inject(headers)`:

```python
import os
from opentelemetry.trace.propagation.tracecontext import TraceContextTextMapPropagator

headers = {
    "x-api-key": os.environ["ANTHROPIC_API_KEY"],
    "anthropic-version": "2026-10-21",
    "anthropic-beta": "managed-agents-2026-04-01",
    "content-type": "application/json",
}
TraceContextTextMapPropagator().inject(headers)
```